**Questions and answers: oncall-kit and its INC-2019 file**

*What is oncall-kit?*
It is a public Anthropic repository on GitHub for putting Claude in a team's incident channel. According to its README, Claude investigates when an alert fires and posts a first-pass diagnosis with a link behind every claim, a human decides what to do, and Claude then watches the fix land and writes down what was learned. The README calls it a reference implementation that is not maintained and does not accept contributions.

*Is INC-2019 a real incident?*
No. The file `test-fixtures/corpus/threads/INC-2019.md` labels itself "FICTIONAL — test fixture" in its title. It is a made-up incident thread kept as sample data.

*What does the thread depict?*
An on-call engineer answers an alert named `mq-stall`, investigates it, states a root cause, applies a fix and closes the incident. In the story the cause is lock contention, the fix is a coordinator restart, and the message reporting metrics back at baseline is marked +23m.

*Can the names and dates in it be cited as events?*
They cannot. Priya Shah, the engineer in the thread, is a sample character. The date 2026-06-15, the 02:45 alert time and the mention of an earlier INC-2012 pattern are likewise part of the fixture and describe nothing that actually occurred.